`$file->id` ties together the two PHP calls that place a local file inside a Claude Managed Agents session. The upload call returns it, and the session creation call accepts it in `resources` alongside a mount path. The code needs PHP SDK 1.0.0 or later and an existing agent and environment.

```php
use Anthropic\Beta\Sessions\BetaManagedAgentsFileResourceParams;
use Anthropic\Core\FileParam;

$file = $client->files->upload(
    file: FileParam::fromResource(fopen('data.csv', 'r'), contentType: 'text/csv'),
);

$session = $client->beta->sessions->create(
    agent: $agent->id,
    environmentID: $environment->id,
    asyncTools: ['type' => 'enabled'],
    resources: [
        BetaManagedAgentsFileResourceParams::with(fileID: $file->id, mountPath: '/data.csv'),
    ],
);
```